**PowerShell commands that won't run under a Claude Code sandboxing policy**

On native Windows, Claude Code can start under a Bash sandboxing policy and still be unable to run PowerShell tool commands, apart from some excluded commands. This matters because most computers lacking Git for Windows give Claude no shell other than PowerShell. Commands from the Bash tool do run, but without a sandbox. The combination behind this is `sandbox.failIfUnavailable` being `false` or absent, which allows startup, together with `sandbox.allowUnsandboxedCommands` being `false`, which stops the PowerShell commands.